An auction house shows specialists a history line for each lot: "cataloguing agent stopped for input at 14:05." The developer currently stamps that line with the server's clock when the notification lands, which is wrong whenever a delivery is retried.

Claude Managed Agents webhooks already include the right time. Each signed notification that Anthropic POSTs has a `created_at` value at the top level of the envelope, beside `type` and `id` and outside `data`. It is a timestamp string such as `"2026-03-18T14:05:22Z"`, and it marks when the event occurred, not when the delivery was attempted. In Python with Flask:

```python
body = request.get_data(as_text=True)
client.beta.webhooks.unwrap(body, headers=dict(request.headers))
occurred_at = json.loads(body)["created_at"]
```

The raw body is verified first, since re-serialized JSON breaks the signature check. For the time of the delivery attempt, the `webhook-timestamp` header is the value to read.